A mid-conversation system message is a system message added partway through a conversation on the Claude API, and only some models and platforms support it. An orchestration mode (a session switch that makes parallel subagent fan-out the default) uses one such message to announce that the mode is active and another to announce that it has ended. Since the switching happens in these messages, the top-level `system` field stays the same from the first request to the last, which preserves the cached prefix.